Webhook ingestion, in the Zoom plugin's guide "Automatic Skill Chaining: REST API + Webhooks" (anthropics/knowledge-work-plugins), is the step where an endpoint receives an event sent by Zoom. The guide's minimum is that the endpoint always returns `200` after the event has been durably enqueued or persisted locally. The order matters in that rule: storage comes first, and the `200` follows. In the guide's Node.js example, the `/webhooks/zoom` handler acknowledges an event with this line:

```js
return res.status(200).send('ok');
```